**Q: Claude Code is installed. How do I launch it on my project? And I have `ANTHROPIC_API_KEY` exported, so it'll never ask me to log in, correct?**

Change into the project and start the CLI, replacing `your-project` with the path to a project directory on your machine:

```bash
cd your-project
claude
```

On first use, Claude Code prompts you to log in. Setting the key isn't enough by itself to bypass that. Two conditions have to be met: the `ANTHROPIC_API_KEY` environment variable is set, and you approve the key when Claude Code asks whether to use it. With both in place, Claude Code skips the login prompt.